The `/claim-chart` skill in the litigation-legal plugin of Anthropic's claude-for-legal repository has a formula-injection guardrail. Claude is told to check every cell written to CSV, XLSX or Sheets for a leading `=`, `+`, `-`, `@`, `\t` (tab) or `\r` (carriage return) and to prefix such a value with an apostrophe (`'`). The default order is neutralize-then-write. A quote beginning with `=HYPERLINK(...)`, for instance, is written like this:

```
'=HYPERLINK(...)
```